After a smooth reconciliation, a fund controller wants to pass along praise. His newest colleague has only a vague remark that getting started was confusing. Neither has a bug to report.

The `tres-request-skill-update` skill in the TRES Finance plugin for Claude Code has a category for each of them. Positive feedback is for something working well that the user wants the team to know about. Here the skill has Claude ask what specifically worked well, whether anything surprised him in a good way, in which workflow or use case it really shined, and whether he would change anything to make it even better.

General feedback covers anything else, including workflow friction, confusion, documentation and onboarding. For the colleague, Claude asks what part of the experience she is reacting to, whether anything was confusing or unclear, and what would have made it better.